A Specification Enhancement Proposal (SEP) for the Model Context Protocol (MCP) is written after the working group reaches consensus, as a proposal that the group wants to sponsor. Until some group agrees to be the sponsor, work in progress lives in a draft pull request. The SEP should come with a prototype that meets the Prototype Requirements. Authors should also consider shipping the idea as an extension, where its shape allows that.